# `/onboarding` Standalone and With Connectors: A Comparison

The commands in Anthropic's HR plugin (`human-resources`, in the GitHub repository anthropics/knowledge-work-plugins) work standalone on details that the user provides, and they do more with MCP connectors, which link Claude to a team's tools. The `/onboarding` skill, which writes an onboarding plan for a new hire, gives Claude separate instructions for three kinds of connector.

**What the user supplies.** The skill asks who is starting, in what role, on which team, on what date and under which manager. The plan it returns follows a template with numbered slots for goals: three aligned to the role at 30 days, two at 60 days and two at 90 days. The template ends with this table, which records each tool, its access level and whether access has been requested:

```markdown
### Tools Access Needed
| Tool | Access Level | Requested |
|---|---|---|
| [Tool] | [Level] | [ ] |
```

**What each connector adds.** Every addition below depends on that connector being connected.

| Connector | What the skill tells Claude to do |
|---|---|
| HRIS (human resources information system) | Pull the new hire's details and the team org chart, and auto-populate the tools access list based on the role |
| Knowledge base | Link relevant onboarding docs, team wikis and runbooks, and pull the team's existing onboarding checklist to customize |
| Calendar | Create Day 1 calendar events and Week 1 meeting invites automatically |

The three connectors affect different parts of the job. An HRIS supplies data about the person and the team and fills in the tools list. A knowledge base brings in the team's own documents and checklist. A calendar connector turns the Day 1 schedule and the Week 1 meetings into events and invites.